A construction reporting app written in C# has Claude produce output files for site managers. The developer now needs to retrieve those files, and she has been looking for file operations under the messages part of the client, where nothing relevant turns up.

File handling on Claude Platform belongs to the Files API, which the Anthropic C# SDK exposes through `client.Files`. Its types are in the `Anthropic.Models.Files` namespace:

```csharp
using Anthropic.Models.Files;
```

When the output comes from Agent Skills, a non-beta feature in the C# SDK, the app downloads it with `client.Files.Download(fileId)` and then calls `ReadAsStream()` on the response. Neither the client path nor the namespace has `Beta` in its name: the path is `client.Files`, and the namespace is `Anthropic.Models.Files`.